An organization's existing tracker and audit systems can stay the system of record, where auditors already expect them, if scan findings are passed along as CSV or Markdown exports or through webhooks. Separately, each vulnerability class that has been fixed in production should gain a test case in the continuous eval suite, which checks the agent's configuration against it going forward. Both recommendations appear in Anthropic's AI-native SDLC playbook of August 2026 as part of running Claude Security.